**Managing the resources of a Managed Agents session**

Adding a resource to a session in the Claude Managed Agents beta Sessions API takes a `POST` to `/v1/sessions/{session_id}/resources` (Add Session Resource), and a `GET` on the same path returns the list (List Session Resources). Working with a single resource uses `/v1/sessions/{session_id}/resources/{resource_id}`. On that path, retrieving is `GET` (Get Session Resource), changing is `POST` (Update Session Resource), and removing is `DELETE` (Delete Session Resource).